**Troubleshooting: diffs and report don't line up after a measured latency search**

These entries apply to a measured latency search on a Claude API workload, in which many speed changes are weighed on an eval and each gets a status in the report's options table.

**Symptom: a diff is tagged *measured*, but the change was only timed.**
The tag depends on the status and on the eval. A change that is kept, dropped or can't tell earns *measured* only after it has met the eval. Before that point, tag it *quality not checked*, even if its status is kept.

**Symptom: a dropped or inconclusive change is tagged *proposed*.**
*Proposed* belongs to changes with the status not tried. A dropped change, or one marked can't tell, is *measured* if it has met the eval and *quality not checked* otherwise.

**Symptom: the user can't see why something vanished early in the search.**
The report is probably missing "combinations by configurations", a section about sets of changes switched on together across combinations of model, effort and thinking. It records the first pass's drops, the number behind each, and whatever was left out.

**Symptom: the user asks what the search cost and how the choices were made.**
Check for "the rules written beforehand". That section pairs the rules with the approved budget and the actual spend.

**Symptom: only the winning setups appear.**
The report uses the standard latency-optimization "What to hand back" skeleton, and its results must include a plot or table covering every configuration. The options table supplies the account of what was tried.